Recipe 03 of the Claude Agent SDK cookbook, the Site Reliability Agent, has read-write remediation abilities: it can edit configuration files, restart Docker services and verify that its fixes worked. The recipe pairs this access with safety hooks. These are PreToolUse hooks that validate write operations, and the checks they apply include pool size ranges and config sanity checks. The recipe is part of the anthropics/claude-cookbooks repository.